Opening a freshly recorded request from a library-catalog assistant, its maintainer spots a live secret in the JSON body: the token for the MCP server that searches the catalog. The plan is to overwrite it with asterisks before replaying the sessions against Claude Sonnet 5.5.

That field has to stay as recorded. Sonnet 5.5 has preserved thinking, a Claude API check that compares the system prompt, tools and earlier messages with the record in each `thinking` block's `signature`. The MCP connector's tools are part of that comparison, so the `drop_block_probe.py` replay script sends an MCP server's `authorization_token` exactly as the application sent it.

The safeguard comes at recording time. The maintainer issues a test-scoped token, captures the conversations with it, runs the replays and rotates the token afterwards. The `x-api-key` and `Authorization` headers are different: they never go into a capture.